The project-artifact skill (anthropics/claude-plugins-official) gathers a project's open pull requests by running two `gh pr list` queries with the GitHub CLI, taking their union and deduplicating by PR number:

```bash
gh pr list --repo <repo> --state open --author <author> \
  --json number,title,url,headRefName,isDraft,mergeable,reviewDecision,reviewRequests --limit 100
gh pr list --repo <repo> --state open --search "head:<prefix>" \
  --json number,title,url,headRefName,isDraft,mergeable,reviewDecision,reviewRequests --limit 100
```

The first filters by author. The second filters by branch prefix, which catches PRs that bots or teammates opened on the project's branches.